`Idempotency-Key` is not accepted by any endpoint of the Claude Tag API, the beta API through which Claude Enterprise organizations manage Claude Tag in Slack. This matters for one operation in particular: sending the same request to create a Claude Tag Bundle twice leaves the organization with two Bundles. When a create-Bundle call times out or comes back with a `5xx` status, pause briefly, list your Bundles to see whether the first attempt succeeded, and resend only after that check.